**Keeping the request count down while a job streams logs**

If a build writes five log messages while the application is between requests to the Claude API, forwarding each message separately would mean five requests and five responses from Claude. Buffering the five messages and putting them in one `tool_result` block needs only one round trip. That per-update price is the reason to batch progress updates, the running results that report on an async tool call before it ends.